Text that reads "given the output you just saw" can reach an agent that hasn't seen the output yet. This ordering is possible in Claude Managed Agents with async tools, a beta feature, when the client attaches that text to a call's result. The agent may read the script's output only after the text is already in effect. The event with this behavior is `system.message`.